Claude's built-in `rg`, used for searches in Claude Code, was changed on macOS in version 2.1.346. In home-folder searches it now skips two folders:

```
~/Library/Containers
~/Library/Group Containers
```

The aim of the improvement is to cause fewer "access data from other apps" prompts during those searches.